**"Compaction that keeps recent turns" and its companion technique**

"Compaction that keeps recent turns" is a variation on the basic loop of on-demand compaction, Claude's beta feature for application-triggered summaries. It preserves the last turns word for word. A second variation, "compaction in the background", allows the conversation to continue while the summary is being written. An application can use both together. If it also sends thinking blocks back to the API and adopts either variation, the rules for compaction and preserved thinking apply to it.